**Three fields my benchmark records have nothing in them**

*So I've got this little harness that saves per-token probabilities, the service tier and the system fingerprint with each run. I swapped in a Claude model by changing the base URL on my OpenAI client, and now those three have no values. Did I miss a setting?*

You didn't. Through the OpenAI SDK compatibility layer, which is the Claude API feature that accepts OpenAI SDK requests, the response fields `logprobs`, `service_tier` and `system_fingerprint` are always empty. No request option fills them in, and the related request fields `logprobs`, `top_logprobs` and `service_tier` are ignored when you send them.

Have the harness accept empty values in those three columns for Claude runs. It can still record `id`, `created`, `model` and the `usage` token totals, all of which are fully supported.